**Apply Changes, Save & Restart, and the mTLS certificate in Claude Desktop on 3P**

**Apply Changes** and **Save & Restart** put the gateway's address into effect in Claude Desktop on third-party (3P), and the app presents the mutual TLS (mTLS) client certificate only after that address is applied. An app that is already configured must be quit and reopened. Two checks follow. **Test connection** verifies the certificate in the operating system's store. Sending a message in the Claude tab and in the Code tab, and confirming that Claude replies, verifies the PEM files.